**Q: I administer Claude Tag and want to connect our monitoring tools. We use CloudWatch plus Datadog on the AP1 site. Are there ready-made options?**

Both are covered. The Claude Code 2.1.275 release (September 17, 2026) added these presets to an access bundle's Credentials tab in Claude Tag admin settings:

- Amazon CloudWatch
- CloudWatch Logs
- Amazon SNS
- Google Cloud Monitoring
- Cloud Logging

It also added Datadog presets for four sites: US3, AP1, AP2 and US1-FED.

One restriction came with the Datadog presets. New Datadog connections became limited to Datadog's read and query API routes, so a connection that you create for AP1 can reach only those routes.